Wei runs one Claude Code session on a laptop and another on a lab workstation, and lets them pass messages back and forth about a simulation. The conversation used to stop after ten rounds. He also found himself repeating his message choices after changing folders.

Claude Code 2.1.361 (January 6, 2027) changed both. The limit on exchanges between sessions on different computers went from 10 round trips to 30 days, and `/config` gained a choice of days. The "Always deliver" and "stop asking" choices for messages between a user's sessions were changed to stay in effect after a switch to bypass mode, a `/cd` or a change to a folder's settings.

Wei opens `/config` to pick the number of days, and his "Always deliver" choice survives his next `/cd`.